Priya, a marketing analyst, has a campaign report going to her director tomorrow morning. She has read it three times and wants a structured last pass instead of a fourth reread.

The `/validate-data` skill in the data plugin of Anthropic's knowledge-work-plugins GitHub repository includes a pre-delivery QA checklist meant to be run before any analysis is shared with stakeholders. It has four groups: data quality checks, calculation checks, reasonableness checks and presentation checks. Together they ask whether the data is sound, whether the math is right, whether the results are plausible, and whether the charts and text communicate them honestly.

Priya can install the plugin and pass her report to the skill:

```
claude plugin marketplace add anthropics/knowledge-work-plugins
claude plugin install data@knowledge-work-plugins
```

```
/validate-data <analysis to review>
```

Working through the checklist is the second step of the skill's workflow, after the review of methodology and assumptions.